**We already have a generic retry handler that re-sends failed Claude API calls, plus queue workers for long jobs. Is extra refusal handling there overkill?**

It's the recommended practice. Retry handlers and background workers each need their own fallback, which is the step that sends a refused request to another model. The goal is to cover every request path, not only the one that users hit directly.

Your generic handler won't do this job by itself. A safety classifier refusal arrives as HTTP 200 with `stop_reason` set to `refusal`, so error handlers and automatic retries don't catch it. Re-sending to the same model rarely helps either, because it usually declines the same request again.

Give the request that the retry handler sends a fallback, and do the same for each worker's request. Both should check `stop_reason` before they use the content.